**Q: Fetching a skill version from the Claude API gave me a 400. I figured a 400 is a 400 and the status is all I get. Is there any way to tell the cases apart in my error handler?**

There is more than the status. Read `error.details.error_code` in the response body. The beta Get Skill Version endpoint, `GET /v1/skills/{skill_id}/versions/{version}`, has two specific codes that can appear there, and both come with HTTP status 400:

- `claude_code_key_creator_not_member`
- `organization_on_hold`

Since they share a status, branching on the status alone won't separate them; compare the `error_code` string. Your handler also needs a fallback path, because this method, like any Claude API method, can return the general HTTP errors as well.